Efficient, affordable review of many documents is a need that makes a large language model (LLM) such as Claude a good fit for legal summarization. Done manually, review at large scale is time-consuming and expensive. Claude processes and summarizes vast amounts of legal material rapidly, which cuts both the time and the cost significantly. The gain is particularly valuable in due diligence, contract analysis, and litigation discovery.